**Decision guide: managing MCP servers that come from Claude Code plugins**

Plugins can bundle MCP servers, declared under `mcpServers` in the plugin root's `.mcp.json` or directly inside `plugin.json`. Once the plugin is enabled, Claude Code launches those servers itself and lists their tools together with tools from manually configured servers. Match your goal to an action below.

**You want to add or remove a plugin's server.** Install or uninstall the plugin. `/mcp` commands do not do this job.

**You want to stop one server but keep the plugin.** Toggle the server off in `/mcp`, where an indicator marks plugin servers. Claude Code stops connecting to it, and the plugin remains in place.

**You want to switch a plugin on or off during a session.** Its servers connect or disconnect when the change applies. If the session has no interactive terminal, do not count on `/reload-plugins` for this: it leaves plugin MCP connections as they are, and your change takes effect in the next session.

**You want to continue the session in another directory.** Use `/cd`. From v2.1.246, Claude Code connects servers for the plugins enabled by that directory's settings, drops servers for plugins no longer enabled, and passes over any plugin that needs an install.

**You want to see how the server is configured.** Find the plugin on disk and read its `.mcp.json` or `plugin.json`. For stdio and WebSocket plugin servers, `claude mcp get` conceals configured values because they can carry credentials. A stdio server prints `Command: stdio` with `NAME=[REDACTED]` for each environment variable. A WebSocket server prints `URL: ws` with `<name>: [REDACTED]` for each header, and `claude mcp list` shows `ws` instead of its URL.